A developer at a conference organizer sees his small server run short of memory when it pulls down all-day Zoom recordings, and he has no idea how far along a download is. The Recording Download Pipeline in the partner-built Zoom plugin (anthropics/knowledge-work-plugins) streams the download to avoid memory issues:

```javascript
const response = await axios({
  method: 'GET',
  url: downloadUrl,
  headers: { 'Authorization': `Bearer ${accessToken}` },
  responseType: 'stream',
  maxContentLength: Infinity,  // Allow large files
  maxBodyLength: Infinity
});

const totalSize = parseInt(response.headers['content-length'], 10);
let downloadedSize = 0;

response.data.on('data', (chunk) => {
  downloadedSize += chunk.length;
  const progress = ((downloadedSize / totalSize) * 100).toFixed(2);
  console.log(`Download progress: ${progress}%`);
});
```

The example sets both `maxContentLength` and `maxBodyLength` to `Infinity` for large files. Progress comes from adding up the bytes in each `data` event and comparing the sum with the `content-length` response header.